Two Owners at sister companies, both on Claude Team, are on the phone. Rosa says to click the **Inventory** tab; Henrik sees no such tab and wonders whether his organization is missing the plugin controls.

Plugin settings for Claude Team and Enterprise organizations appear in one of three layouts, and what **Organization settings** lists tells them apart:

- **A Plugins & skills page**, with tabs such as **Inventory**, **Marketplaces**, **Requests** and **Policy**.
- **A Library group**, with separate pages such as **Plugins**, **Marketplaces**, **Requests** and **Policy**.
- **A Skills page beside Plugins and Marketplaces pages**, an earlier layout whose pages and controls can differ from those in the other two.

Henrik finds a **Library** group. His **Plugins** page lists what Rosa's **Inventory** tab lists, so he can follow along there. Had he seen the earlier layout, her directions might not have matched his screen.